# Troubleshooting deactivation and reactivation in Claude for government

These entries cover problems on the **Users** page of the organization admin portal, where organization owners manage accounts through the **…** menu on each user's card.

**Deactivate is off for this person.**
Check whether they are a Primary Owner or a tenant administrator. A Primary Owner, the organization role that can do everything an Owner can and also grant or remove the Primary Owner role, can't be deactivated until their role is changed. An Owner can't make that change. It takes another Primary Owner, or a tenant administrator unless the organization manages its own billing account. A tenant administrator holds a separate tenant-level membership, managed on the Admins page, and **Deactivate** stays off until that admin access is removed.

**The menu says Managed by your identity provider.**
The **Users** page isn't the place to change this account's status. Go to your directory and deactivate or reactivate the person there.

**A deactivated person got access again.**
Look for them in your directory. An active entry carrying the same email address can restore their access, so deactivate or remove that entry as well.

**The deactivated account isn't in the list.**
Open **Filters** and turn on **Show deactivated**. The card then appears, and **Reactivate** is in its **…** menu.

**A reactivated user came back without their seat tier.**
That is expected. Reactivation restores the account with the role it had, and the seat tier, which controls model access and usage, is not kept. Assign one with the **Seat tier** dropdown on the card.